The `morning-plant-pulse` skill in Anthropic's Claude for Manufacturing plugin tells Claude to run anyway when last night's export did not land. The gap is reported prominently, and yesterday's data is never silently reused. The day record is stored with this flag:

```
data_complete: false
```

The trend then shows a gap for that day, never a zero. When only one line's export is missing, the run reports on what is there and names what is missing.